**Continuing gateway sign-in when the OS broker fails**

If the OS Microsoft Entra broker is absent or reports a fault, Claude Desktop on 3P can carry on a broker-flow gateway sign-in in the system browser. Enable this with `browserFallback` in `inferenceGatewayOidc`, a deprecated key that keeps working. Two preparations are needed: both the broker and browser redirect URIs must be registered, and `resource` must stay unset. Be aware that any refresh token returned after the fallback is stored by the app, and that device-checking Conditional Access policies may turn the browser sign-in away.

```json
"inferenceGatewayOidcAuthFlow": "broker",
"inferenceGatewayOidc": {
  "clientId": "<client-id>",
  "issuer": "https://login.microsoftonline.com/{tenant-id}/v2.0",
  "browserFallback": true
}
```